Roughly 25 GB of free disk and a minimum of 8 GB of RAM are the numbers to check on a Linux computer before handing tasks to Claude there. The disk space goes to the workspace image, and the workspace takes 4 GB for as long as it runs. These figures are the start-up requirements for Claude Cowork, a paid-plan feature, and Unified Claude in Claude Desktop on Linux, which is in beta.